**Creation and Verification in Agent SDK Dev: A Comparison**

Agent SDK Dev (the Claude Agent SDK Development Plugin, found on the Claude plugin marketplace) is a kit for building Claude Agent SDK applications in either Python or TypeScript. It spans development from the first scaffolding of a project to checking it against best practices, and it has two main features that differ in timing, form and purpose.

| | Project creation | Verification |
|---|---|---|
| Form | The `/new-sdk-app` command | Verification agents |
| When it is used | At the start of a project | After development |
| Purpose | Create a new Agent SDK project | Check an existing Agent SDK application |

Project creation depends on the developer's answers. When `/new-sdk-app` runs, its interactive prompts ask which language to use, what the project is called, what type of agent it is, and what starting point to build from.

Verification works on what the developer has built. In broad terms, the agents review an application for documentation completeness, security practices, type safety and correct use of SDK patterns. Item by item, they check seven things: SDK installation, environment setup, correct usage patterns, type safety, import structures, error handling and documentation.

The choice of language matters to both features. TypeScript or Python is one of the selections made at the creation prompts, and among the seven verification checks, type safety is the one designated for TypeScript.